**I'm new to all this and my repo has no docs yet. Which skill in the Redocly plugin for Claude would get a documentation site started?**

Start with the skill named simply `redocly`. Within the Redocly plugin in the Claude marketplace, it is the one that sets up, writes, previews and publishes documentation with Redocly. Its listed uses include setting up Redocly in a repository, creating a docs site and documenting an API, so an empty repository is a fitting case for it. The skill isn't limited to new work, since it also handles existing Redocly projects.